An on-call engineer, Lucía, sorts her service's network errors into two groups: connections that took too long and connections that simply failed. She uses `DefaultAioHttpClient` from the Anthropic SDK for Python and asks whether its underlying network code blurs those groups.

Anthropic PBC edited the code to prevent that. The client's transport, the layer that carries HTTP requests, comes from a vendored (copied-in) version of httpx-aiohttp. In its `transport.py`, a table named `AIOHTTP_EXC_MAP` maps aiohttp exceptions to httpx exceptions. Anthropic PBC changed two of its entries so that a connection that fails without timing out is not reported as a timeout.

After the change, `aiohttp.ClientConnectionError` maps to `httpx.ConnectError`, and `aiohttp.ConnectionTimeoutError` maps to `httpx.ConnectTimeout`. Both edits are listed under Modifications in `src/anthropic/_vendor/httpx_aiohttp/NOTICE.md`.